**Q: For interest coverage, the 3-statement-model skill divides EBIT by interest expense, correct? And how does it handle leverage?**

A: The numerator is EBITDA, not EBIT. In the 3-statement-model skill from Anthropic's anthropics/financial-services repository, Interest Coverage is EBITDA / Interest Expense, and it measures the ability to service debt. Leverage is expressed with two multiples that use LTM (last twelve months) EBITDA. Total Debt / EBITDA, the leverage multiple, is Total Debt / LTM EBITDA. Net Debt / EBITDA, which measures leverage net of cash, is (Total Debt - Cash) / LTM EBITDA. All three are credit metrics for the Balance Sheet tab, which Claude is told to calculate only if the user prompts for credit analysis or the template explicitly requires it.